**`auto` with several tools can select an unintended one**

`tool_choice={"type": "auto"}` lets Claude choose among all the tools in a Claude API request, so a request without a well-written prompt may trigger a tool the developer did not intend. In the Claude Cookbook "Tool choice" notebook (published May 15, 2024), `claude-haiku-5-5` had both `print_sentiment_scores` and `calculator` available. Given the tweet "I love my cats! I had four and just adopted 2 more! Guess how many I have now?", it called `calculator` with `num1=4` and `num2=2`, although the function's goal was sentiment analysis.